Chain-of-thought (CoT) prompting encourages Claude to break its reasoning into a step-by-step chain of thoughts rather than providing only the final output. The Claude Cookbook recipe "Building a moderation filter with Claude" (published March 3, 2024), which uses `claude-haiku-5-5`, presents it as one technique that can enhance content moderation. Applying it means modifying the moderation prompt so that it explicitly instructs Claude to lay out its process in clear steps inside `<thinking>` tags.